A data engineer installs the Claude Code CLI on a new laptop and sets aside an afternoon to tune her terminal before typing a single prompt, assuming the tool needs special setup. It doesn't: Claude Code works in any terminal without configuration.

Terminal configuration becomes relevant only when a specific symptom appears. Examples include Shift+Enter submitting a message instead of inserting a newline, or Option-key shortcuts doing nothing on macOS. In those cases the goal is to get the terminal to send the right signals to Claude Code.

Keybindings solve a different problem. They change which keys Claude Code itself responds to. If she wants another key to trigger an action, she edits her keybindings; if a key she presses never reaches Claude Code correctly, she adjusts the terminal. With no symptom showing, she can start working right away.